A tax accountant wants to see how the acquisition cost carried on a client's crypto changed over the year and which assets produced the biggest wins and losses. The TRES Finance Cost Basis Roll Forward report (`COST_BASIS_ROLL_FORWARD`) holds that information, and the playbook of the `tres-report-analyzer` skill in the TRES Finance plugin for Claude Code sets out what Claude should pull from it. On the Summary tab, Claude compares opening and closing total cost basis, reports total realized gains during the period, and checks whether the roll-forward balances. On the `raw_data` tab, it is told to list the top 5 assets by realized gains (positive) and the top 5 by realized losses (negative), flag any rows where check columns are non-zero, and give the total change in unrealized gains across the period.